**One procedure for many projects, and for sessions with no code**

Gabriel runs internal tooling for a logistics firm and has been pasting the same incident write-up instructions into a dozen repositories. Some of his agents work without any repository, so they never receive those instructions.

In Claude Managed Agents (beta `managed-agents-2026-04-01`), the Skills API suits this better than repository skills, which are `.claude/skills/` folders discovered only when a session mounts a GitHub repository. The Skills API is the choice when a skill is an organization-wide asset that spans repositories, needs versioning independent of any codebase, or must be available in sessions that mount no repository.

Gabriel uploads the instructions as a skill and references it on the agent definition in the Anthropic Python SDK:

```python
skills=[{"type": "custom", "skill_id": ...}]
```

The `...` stands for his uploaded skill's ID. Repository skills can still accompany it on the same session.